`system`, the Messages API field for the system prompt, can tell Claude at which moments to write progress updates, its brief notes to the person watching an agent. Name the moments directly. This Python fragment targets Claude Opus 5.5 with the beta display setting on:

```python
model="claude-opus-5-5",
thinking={"type": "adaptive", "display": "updates"},
betas=["thinking-display-updates-2026-08-18"],
system="Give an update before the first tool call and at the end.",
```

Claude Opus 5.5 can still skip an update or put a short remark in a text block, so the app should handle both outcomes.